**Q: Quick sanity check before I hit submit on my CVP application. Anything people overlook with the evidence links? My bug bounty profile is set to private, if that matters.**

It does matter. Every link in an application to Anthropic's Cyber Verification Program (CVP) should work and be publicly visible, and that includes bug bounty profiles. Make yours public before you submit, then test each of the other links too.

The second thing to check is names. The name that appears on your evidence should match the organization or person that Anthropic is verifying. If you are verifying as an individual, the evidence should carry your name, and if you are verifying as a business, it should carry the organization's name. Both checks help speed up the review.